Microscope time at a university biology lab is booked through an MCP server on the campus network. The lab's developer already hosts the sandbox for a lab-assistant agent on campus machines, and is sketching a separate relay program to pass booking requests along.

Claude Managed Agents (beta, header `managed-agents-2026-04-01`) offers a more direct route. When a session runs in a self-hosted sandbox, the environment worker can serve custom tools from that sandbox. A custom tool is a user-defined operation: Claude emits a structured request for it and doesn't run it itself.

Tools served this way can include ones that wrap an MCP server inside your own network. The developer can therefore define a booking tool that wraps the campus server and have the environment worker serve it. This option is for sessions that run in a self-hosted sandbox.